At a regional utility, an architect maintains an old billing application. She had Claude read the repository and draft an overview of its main areas, yet she suspects that much of what matters, like how charges are calculated, is not captured there. Is the overview enough?

Possibly not. Anthropic's article "The path to an AI-native SDLC: where and how to start," dated December 17, 2026, warns that a map of the repo drafted by Claude may not be enough for legacy apps and for monorepos, which are single repositories holding many projects. Its advice is to keep current documentation, both technical and non-technical, in a place Claude can access, such as a wiki. That documentation can include API documentation, business rules and logic, and how key workflows run. For the architect, the billing rules belong in such a place, kept up to date.